An empty or cut-off answer that arrives with HTTP status 200 and a `stop_reason` of `refusal` means that a safety classifier declined the request. Two Fable models (Claude Fable 5.1 and Claude Fable 5), two Mythos models (Claude Mythos 5.1 and Claude Mythos 5), two Opus models (Claude Opus 5.5 and Claude Opus 5), Claude Sonnet 5.5 and Claude Haiku 5.5 make up one platform's list for this Messages API behavior. That platform is Amazon Bedrock, whose list of models for classifier refusals differs from the one for Amazon Bedrock (bedrock-runtime).